The inference credential of self-hosted Claude Managed Agents can take more than one form. It is the credential that authenticates your server's model calls to the inference provider, the place where the model runs. Examples include a Claude API key, your cloud provider's credential, and the token that your own model gateway accepts. In each case, the server is the holder.